Claude for Google Workspace and the Google Workspace connectors in Claude have similar names but work in opposite directions. The connectors serve a chat at claude.ai: while the user talks to Claude there, Claude can search and reference their Drive, Gmail, and Calendar. Claude for Google Workspace is a beta extension for Pro, Max, Ultra, Team, and Enterprise plans that brings Claude, as a sidebar, into the Docs, Sheets, or Slides file the user already has open.